# Decision Guide: Where to Send Each Reserve Review Request

Claude Academy's insurance reserve workflow uses a Claude Cowork conversation, Claude for Excel and Claude for Word. Choose the tool by what the request works on and by how far the review has progressed.

| Request | Tool | When |
|---|---|---|
| Validate formulas and compare with the prior period | Conversation with Claude in Claude Cowork | First |
| Repair workbook formulas | Claude for Excel | With the file open |
| Draft the filing narrative | Claude for Word | After you sign off on the workbook |
| Compare link ratios with NAIC industry benchmarks | The conversation where the review ran | As a follow-up |
| Run a tail-factor sensitivity | Claude for Excel | Once the workbook is clean |
| Draft the methodology change disclosure | Claude for Word | Once the reserves are locked |

A link ratio is a development factor between two ages of claims data, such as 12-24 months. A sensitivity recalculates a result under several input values, as in this Claude for Excel prompt:

```
rebuild the tail sensitivity — show ultimate at tail factors of 1.010, 1.015, 1.020, 1.025, hold everything else constant
```

**If the request needs prior filings or the latest state bulletins,** Claude gets them through the NAIC connector. In this workflow, that connector is a custom remote MCP (Model Context Protocol) server that your own team hosts.

**If the same review returns every quarter,** get it working for one segment and then ask Claude to save it as a skill. The next quarter's review will follow those same steps across all your lines.